A freelance developer maintains an email-sorting tool that runs both for her own consultancy and for a client's company, each with a separate Anthropic organization. After a messy deployment, she can't tell which organization's key the production server is using, and she has been comparing key strings by hand.

The Claude API answers this question in its responses. On February 10, 2025, Anthropic added the `anthropic-organization-id` response header to all API responses. Its value is the ID of the organization associated with the API key that made the request. She can send a request from the production server, read `anthropic-organization-id` from the HTTP response headers, and compare it with the organization she expects. Logging that header with each call gives her a running record of which organization served the traffic.